**Design note: prompt conventions for a team that uses Claude for financial analysis**

*Context.* Several analysts on the team repeat the same company analyses with Claude and its financial data integrations. This note records four conventions for their prompts.

*Convention 1: recurring analyses use a shared structure.* When a prompt produces a good result, it is saved as a template. Each recurring analysis has one consistent prompt structure that gets reused, so nobody rewrites the request from nothing on the next run.

*Convention 2: terminology stays the same from start to finish.* An analysis that begins by asking for "free cash flow" keeps using that term in every later message of the same analysis.

*Convention 3: the data source appears by name.* Prompts say Daloopa or Kensho/S&P Global explicitly. The two differ in content: Daloopa concentrates on SEC filings and fundamentals, and Kensho supplies S&P Global market data and business relationships.

*Convention 4: citations are requested when accuracy is critical.* In those cases the prompt asks Claude for source citations.

*Example that follows all four conventions,* saved as the template for a recurring growth review:

```
Using Daloopa, retrieve Microsoft's (MSFT) revenue, operating margin,
and free cash flow for Q1 2023 through Q4 2024, then calculate
year-over-year growth rates. Include source citations.
```

To reuse it, an analyst swaps the company, ticker and period, leaves the metric names as written, and keeps the final sentence whenever the accuracy of the figures is critical.